To list models once under another saved login and keep your default as it is, name the profile on that command alone. The Anthropic CLI (`ant`), which calls the Claude API from the shell, accepts the name in two forms. The environment form sets a variable in front of the command, as in `ANTHROPIC_PROFILE=<name> ant models list`. The flag form places the name right after the binary, as in `ant --profile <name> models list`.